A brewery's production planner sends batch-scheduling jobs to an agent on Claude Managed Agents. When a job feels slow, the developer can't tell whether the time went to her own calls or to the agent's work, so she scatters timestamps through her logs.

OpenTelemetry on Claude Platform divides this picture between two kinds of tracing. Anthropic SDK tracing emits a span, a record of one operation, for each request that her code sends. API tracing covers the session and the agent's work in it. To see both sides, she sets up both.

For the SDK side, she installs the latest Anthropic SDK and registers a tracer provider before the first call. Her application's exporter then sends the spans to her observability platform. SDK tracing of Managed Agents is available on the Claude API, Claude Platform on AWS, and Claude Models on Google Cloud (Anthropic managed).